An engineer testing a build-troubleshooting agent sees it alter a shared runbook file with a shell command, although the runbook was attached as view-only. The command succeeded, and he fears the team's copy has changed.

The team's copy is intact. In a Claude Managed Agents self-hosted sandbox (beta), a memory store attached with `access: "read_only"` is downloaded by the SDK's `EnvironmentWorker` to a directory under `/mnt/memory/`. The `write` and `edit` tools refuse changes there, but the `bash` tool is not blocked locally and can modify the files on disk.

Such edits never sync, because nothing uploads from a read-only store. The store on Anthropic's side remains the source of truth, and the next remote change overwrites the local edit. Until then, the sandbox holds the altered file. If the agent should make lasting runbook updates, a shell edit to a read-only store will not deliver them.